**The stop looked resumable, but there is nothing to send back**

A client might assume that hitting the length limit, reaching the server timeout or getting a paused turn always yields a way to continue. On the Claude API's Resumable Messages beta (`resumption-2026-10-08`), that assumption can fail: such a response may lack an `available` token in `stop_details`, and then no resuming request is possible. The next step depends on why the response stopped. The client reads `stop_reason` and follows the handling for `max_tokens`, `server_timeout` or `pause_turn`. Three other values get their own handling too: `model_context_window_exceeded`, `refusal` and `tool_use`.